**`study-plan` and `session`**

`/law-student:study-plan` and `/law-student:session <subject> <n>` are linked skills in the Law Student Plugin from Anthropic's claude-for-legal repository. The study-plan skill builds or updates a long-term plan that has phases, subjects arranged by weakness, and an adaptive daily schedule drawn from session history. The session skill runs a focused set of N questions on one subject and then updates the plan with the results.

```
/law-student:study-plan
/law-student:session <subject> <n>
```